Message threads have their own ending for a structured-output mismatch during streaming. With Claude Opus 5.6 or Claude Sonnet 5.6, if the stream has already delivered part of a tool call and the output then fails to match its schema, the stream finishes with an `error` event. The Claude API request remains valid. Drop what arrived, leave the partial tool call unrun, and handle the event as `stop_reason: "schema_enforcement_failed"`, where a resend uses a new thread.